`output_config.effort` is the request field in the Claude Messages API that selects an effort level, meaning how many tokens Claude spends when responding. If the field has no value, the model's default level is used. This Python SDK call runs Claude Opus 5.6 at `medium` effort:

```python
client = anthropic.Anthropic()

response = client.messages.create(
    model="claude-opus-5-6",
    max_tokens=4096,
    messages=[
        {
            "role": "user",
            "content": "Analyze the trade-offs between microservices and monolithic architectures",
        }
    ],
    output_config={"effort": "medium"},
)
```